**`wait_for_idle_status` and the archive calls (Claude Managed Agents, Python SDK)**

`wait_for_idle_status` is a helper from the Claude Cookbook's `utilities.py`. It polls `sessions.retrieve` until the session's status field settles, and it opens the cleanup sequence for a Claude Managed Agents run. The session, environment and agent are then archived in that order:

```python
from utilities import wait_for_idle_status

wait_for_idle_status(client, session.id)
client.beta.sessions.archive(session.id)
client.beta.environments.archive(env.id)
client.beta.agents.archive(agent.id)
```

The wait comes first because of a race. Even after the event stream has yielded `session.status_idle`, the session record can briefly still read `running`, and an immediate archive call can then return a 400.